Kenji maintains a nightly job that produces supplier summaries. His code assumes an agent's work either passes review or keeps going, so it has no branch for a run that ends any other way.

He uses Outcomes in Claude Managed Agents (beta), in which a grader agent checks a writer agent's artifact against a rubric. Each grading pass ends with a `span.outcome_evaluation_end` event, and its `result` has four terminal values: `satisfied`, `max_iterations_reached`, `failed` and `interrupted`. The verdict `needs_revision` is not terminal; it means the writer revises and the loop continues.

Only `satisfied` says the artifact passed. A run can instead hit the cap set by `max_iterations` (default 3, maximum 20), and it returns `failed` when, for example, the task description and the rubric contradict each other about the artifact's location or format. Kenji's job should treat all four terminal values as endings and keep listening on `needs_revision`.